**Q: Designing for resilience. Does it make sense to keep Claude Platform on AWS as a fallback for our Bedrock traffic, or do they share a backend anyway?**

It is a supported pattern. Claude Platform on AWS uses a capacity pool that is separate from Amazon Bedrock and also separate from the first-party Claude API. You can run workloads on more than one of these platforms and fail over between them.

Limits are handled by different parties: Anthropic manages rate limits and quotas for Claude Platform on AWS, and AWS manages them for Bedrock. Your failover code also has to account for each offering's own base URL, API surface, and SDK client, such as the beta `AnthropicAWS` client for Claude Platform on AWS.